After a reorganization, engineering manager Hana wants to check that Datadog shows the right groups with the right people in each, and she wants to see which access levels exist. Three v2 calls in the Datadog REST API cover this, as listed in the endpoint reference of the `datadog-api` skill in Anthropic's claude-tag-plugins repository.

```
GET /api/v2/team
GET /api/v2/team/{id}/memberships
GET /api/v2/roles
```

The first call lists teams, and its path uses the singular `team`. The second returns the membership of the team identified by `{id}`, so Hana calls it for each team she wants to check. The third returns RBAC roles, meaning the role-based access control roles in Datadog. Those roles affect API work too, because a Datadog application key inherits the role of the user who created it.